Before wiring Claude to a museum's ticketing tools, a contractor wants to know how many containers a local trial puts on his machine. For reaching a private MCP server, Claude Platform has MCP tunnels in research preview, and their quickstart uses a `docker-compose.yaml` with three services.

Two of them form the tunnel stack: `mcp-proxy`, which terminates inner TLS and holds the routes, and `cloudflared`, which runs with the tunnel token and registers the tunnel connections. The third, `hello-mcp`, is a sample Python MCP server that runs alongside the stack and gives Claude something to call.

All three services carry the same restart policy:

```yaml
restart: unless-stopped
```

The contractor can plan on two containers for the tunnel itself plus one for the sample. This setup is the shortest path for local testing, with credentials provisioned manually.